The Rootly MCP server, which connects AI agents to the Rootly incident management platform, supports two ways to authenticate. One is OAuth2 login and the other is API token auth. Its listing in the Claude marketplace presents them as alternatives, in the words "OAuth2 login or API token auth," so a connection can be set up with either method.